**Two ways to declare computer use, side by side**

Requests to the Claude API can describe computer use, Claude's ability to operate a desktop, in two shapes. The current one is the computer toolset, `computer_toolset_20260801`. The earlier one is a single tool, `computer_20251124`.

| | Computer toolset | Earlier tool |
|---|---|---|
| Status | Generally available | Beta |
| Beta header | None | `computer-use-2025-11-24` |
| `name` in the `tools` entry | Absent | `"computer"` |
| Display size | Not declared | `display_width_px`, `display_height_px` |
| Where the action appears | The `name` of each `tool_use` block | `input.action` |

The toolset entry is as short as an entry can be:

```json
{"type": "computer_toolset_20260801"}
```

The earlier tool's entry describes the screen. The dimensions here are sample values:

```json
{"type": "computer_20251124", "name": "computer", "display_width_px": 1280, "display_height_px": 800}
```

A request carries one shape or the other. The two forms can't share a request, so an application cannot list both entries and leave the choice to the API or the model. Code that supports both has to pick one when it builds each request.

The earlier tool has not disappeared. It keeps working, but only on the models and platforms that offer it. Claude Opus 5.6 and Claude Sonnet 5.6 are not among them: on these two models the earlier computer use tools return a 400, and that holds on Amazon Bedrock as well. An application that targets either model declares the toolset.